The error logger in a ferry ticketing assistant keeps the first forty characters of each failure and throws away the response headers. When requests with thinking turned on start failing and the team can't find the cause, their logs hold too little for a useful support request.

For a thinking problem on the Claude API, support should receive two items: the `request-id` header of the response, and the error message in full. A clipped message loses detail. Several thinking errors open with a position in the form `messages.{i}.content.{j}`, and the words that tell them apart come afterward.

The team updates the logger to record the `request-id` header and the uncut error text for each failed call, reproduces the failure, and sends both to support.